A junior analyst compares a client's balance in two systems on a Monday morning and sees different numbers, one dated Friday and one dated that day. He wonders whether to report a data problem. The `/pre-meeting` skill in Anthropic's Claude for Financial Advisors plugin states the rule as "Different as-of times are lag, not conflict." An as-of time is the moment a figure describes, and a custodian's balances and a portfolio platform's balances can carry different ones. A difference that matches the gap between those times is expected and is not a material conflict. The skill tells Claude to show each figure's as-of date beside it, so a reader of the prep doc can see the point in time each number reflects.